**Checklist: handing a folder of work to Claude Cowork**

Claude Cowork takes a goal, works directly in the folders and tools a user chooses, and delivers finished work for review, with no copying from a chat or pasting into files. Because its actions on files and in connected tools are real, a handoff has stages.

**Before the task**
- Select the folders and tools. Claude is designed to work only within what you choose.
- Gather the inputs. Anthropic's examples use inbound agreements plus your playbook for first-pass contract review, regional exports and budget files for recurring close work, and a quarter of call notes for a sales read-back.
- Enable permissions settings if you want Claude to show its plan and wait for approval before anything significant.

**While it runs**
- Steer from anywhere. You can redirect or stop Claude anytime.
- Expect to approve deletions, since deleting anything needs your approval.

**When it comes back**
- *Contracts:* read the memo for each contract. Every departure that Claude identifies is cited to its clause, and gaps outside the playbook's coverage are marked for your review.
- *Close work:* open the working spreadsheet, look at the flagged variances and read the note on what didn't reconcile.
- *Call notes:* the memo covers the status of every open deal, the blocker each customer named and the recurring objections, each one quoted from the note it came from.